**Message threads (Claude API, beta)**

Message threads are a beta feature of the Claude API that keeps a conversation on the server, so a client does not have to resend the whole history with each call. After the first request creates the thread, later requests carry only their new messages and the ID of the previous response. The benefit grows with the size of the conversation. A chat that has accumulated images, documents, or hundreds of tool results has far more to stop uploading than a short exchange of text.